**Fewer thinking-capable models in Managed Agents than in direct calls?**

*My hunch is that Managed Agents supports a smaller set of models for adaptive thinking than the Messages API does, and that I have to switch it on. True?*

Neither part holds. Adaptive thinking, where Claude decides for each request whether to think and for how long, is always on in Managed Agents.

It's available with Managed Agents on three platforms: the Claude API, Claude Platform on AWS, and Claude Models on Google Cloud (Anthropic managed). Within each one, the Managed Agents model list is identical to the Messages API list. Differences appear between platforms instead. Claude Mythos 5.2, for example, is listed for both APIs on the Claude API and on Anthropic-managed Google Cloud, and for neither on Claude Platform on AWS.